A department head in a fast-moving field hears that Claude can search manuscripts before journals print them. She asks who in her building would actually benefit and how much earlier they would see new work.

Claude's bioRxiv connector, which reaches the bioRxiv and medRxiv preprint servers, is intended for a wide group. Academic researchers monitor their field with it, and in fast-moving areas preprints give them a 3-12 month lead time over formal publication. PhD students and postdocs find recent work for literature reviews. Grant reviewers and funding officers track outputs from funded grants, while journal editors and publishers discover preprints to solicit. Pharmaceutical and biotech scientists watch early-stage research on drug targets. Science journalists verify preprint status before reporting, and meta-researchers and bibliometricians analyze preprint-to-publication rates. All of them should remember that preprints are not peer-reviewed.